A finance analyst at a marketing agency estimates AI spending in her own spreadsheet, because account managers keep asking roughly what their usage costs. She asks the agency's administrator whether Claude Desktop on 3P (third-party) can display an estimate itself.

Cost display is managed by three keys in the Connection category. `inferenceModelPricingEnabled` appears in the app as "Show estimated cost", which is the setting she is asking about. `inferenceModelPricingMultiplier` is named "Price multiplier", and `inferenceModelPricing` is named "Model pricing". The administrator can set them in an MDM profile or the local configuration file, or return them from a bootstrap server, unless a key is labeled otherwise. All three carry the Admin Console badge, meaning that they also work with Admin Console deployments.